**Checklist: before sending timing results from a `latency-optimize` session**

An agent following the claude-api skill's `latency-optimize` workflow, which shortens the time per completed task in a Claude API application, can run through this list before it reports and asks for a decision.

1. **Was the timing reference read?** As soon as something is going to be timed, `shared/latency-optimization/measuring.md` applies. It covers what to log, percentiles, how to compare two versions, and the probe, a script that times one request shape.
2. **Were both versions timed in one run?** The current setup and the change need the same tasks and the same client, because latency varies with traffic load and time of day.
3. **Does each table carry what the user cares about?** If the user cares about money as well as time, every table gets a cost column next to its latency column. Tables belong in the report file when the work produces one, not in the chat.
4. **Do the findings come first?** The reply states what was found, and the request for a decision follows.
5. **Are the decisions in one call?** The `AskUserQuestion` tool presents questions with concrete options and collects the user's choices. The cost limit and the result to apply can both go into a single call. Each question gets two to four options, with the recommendation first and labelled "(Recommended)".
6. **Is there a hand-written "Other" option?** Remove it. `AskUserQuestion` appends a free-text option automatically, so a second one is a duplicate.
7. **Is the tool available?** In headless runs it may not be. The fallback is one short question at a time; if the user said not to wait, the agent states its assumption and continues.